Small multiples, in the data-visualization skill of Anthropic's Data Analyst plugin, means a grid of small charts with one panel per category. The skill's matplotlib pattern caps the grid at three columns and computes enough rows to hold every category. Each column adds 5 to the figure width and each row adds 4 to its height. Passing `sharex=True` and `sharey=True` makes all panels share their axes.

```python
categories = df['category'].unique()
n_cats = len(categories)
n_cols = min(3, n_cats)
n_rows = (n_cats + n_cols - 1) // n_cols

fig, axes = plt.subplots(n_rows, n_cols, figsize=(5*n_cols, 4*n_rows), sharex=True, sharey=True)
```